Fourteen days is the window for asking Anthropic's support team to restore a line that Claude took out of a user's memory, even though such lines are held for up to 30 days before deletion. Pausing or resetting memory shortens the hold, with deletion usually following within a week. Copies may persist in Anthropic's systems up to 30 days beyond deletion, like other deleted data, and longer if the law or safety policies require it. These periods apply to lines removed by Claude's background memory review on Pro, Max, and Ultra plans.